**Scope of `client.beta.organization` on August 26, 2026**

`client.beta.organization` in the Claude SDKs, together with the `ant` CLI, gained Admin API coverage on August 26, 2026 for these areas: organization info, members, invites, workspaces and workspace members, API keys, rate limits, service accounts, workload identity federation issuers and rules, and customer-managed encryption keys. Some endpoints were left out and remained curl-only, namely usage and cost reports and the Claude Enterprise user-management and analytics endpoints.